**Unauthenticated MCP servers can't offer webhook events**

Poll and push are the only event delivery modes open to an MCP server that has no authentication. Webhook delivery is excluded because a subscription identified just by callback URL, event name and arguments could be guessed, letting a stranger cancel another tenant's subscription or swap its signing secret. SEP-3415, the MCP Events Extension proposal created 2026-10-05, closes that hole by requiring an authenticated principal on both `events/subscribe` and `events/unsubscribe`. When no authorized principal is present, the server MUST answer with the error `Forbidden`.